**Can the smaller families reason first too?**

A volunteer building a shift scheduler for an animal shelter assumes that working through a problem before answering is reserved for Opus, Fable, or Mythos models. Her app calls `claude-haiku-4-5-20251001` on the Claude API, and she has been splitting schedules into hand-made steps to compensate.

Thinking, the work Claude does before it answers, is supported on her model. Two Haiku models have it: `claude-haiku-5-5` and `claude-haiku-4-5-20251001`. Four Sonnet models have it as well: `claude-sonnet-5-6`, `claude-sonnet-5-5`, `claude-sonnet-5`, and `claude-sonnet-4-6`. She can stay on Haiku or try a Sonnet model and configure the feature with the `thinking` field in either case. Fitting volunteers' availability into shifts depends on steps, which is where thinking helps most. The full thinking is billed, whichever `display` value she picks.